**Opening, using and closing a client connection by hand**

Manual control of a multi-turn session in the Python Agent SDK comes down to three steps: connect to Claude, send requests, then hang up. On `ClaudeSDKClient`, the first step is `connect()`, which can also take an opening prompt or a message stream. Requests go out in streaming mode through `query()`, as a string or an async iterable of dicts, with `session_id="default"` unless you set another. The last step is `disconnect()`.

```python
import asyncio
from claude_agent_sdk import ClaudeSDKClient


async def main():
    client = ClaudeSDKClient()
    await client.connect()
    await client.query("Hello Claude")
    async for message in client.receive_response():
        print(message)
    await client.disconnect()


asyncio.run(main())
```